An authentication token is sent alone, under Claude API version `2026-10-21`, when it is the client's one credential. In the Python, TypeScript, Go, PHP and Ruby SDKs, old code that removed `X-Api-Key` to achieve this should be deleted. Converting it to remove `Authorization` would discard the token.

```python
client = Anthropic(auth_token=token)
```

The environment alone may not select the token: when nothing is passed in code and `ANTHROPIC_API_KEY` is set along with `ANTHROPIC_AUTH_TOKEN`, the client uses the key.